A pipeline that points Claude at documents by URL, processes them in batches, and then queries usage through the API hits an unsupported feature at each step on Amazon Bedrock's `bedrock-mantle` endpoint. URL sources for documents and images are unavailable there, as is the Files API. The batch step needs Message Batches and the usage step needs Usage and Cost, and both endpoints are absent, along with Compliance, Admin, and Models.